Ten times the page size means about ten times the tokens in the typical figures for retrieving pages with Claude: a 10 kB average webpage uses around 2,500 tokens, while a 100 kB documentation page uses around 25,000. Those tokens are the whole cost, since the Claude API's web fetch tool adds no fee. To check how many fetches a request performed, look at `usage.server_tool_use.web_fetch_requests`, shown in this excerpt of a response:

```json
"server_tool_use": {
  "web_fetch_requests": 1
}
```